An employment lawyer runs his weekly check and gets almost nothing for one agency he follows. He wants to be sure the assistant won't quietly pad the report with things it remembers or finds online.

The `reg-feed-watcher` skill in anthropics/claude-for-legal (regulatory-legal plugin) has a rule called "No silent supplement." When a feed pull returns few or no results for a watchlist regulator, Claude is told to report what was found and stop, not to fill the gap from web search or model knowledge without asking. It then offers four options:

1. Broaden the date window.
2. Try a different feed or MCP.
3. Search the web, with results tagged `[web search — verify]` and checked against the issuing authority's website before relying.
4. Stop here.

The skill's reason: "A lawyer decides whether to accept lower-confidence sources; Claude does not decide for them."